**Am I right that `aio-inclusion-control-review` leads to a decision that the owner reviews and that can be undone?**

Yes. The skill belongs to the Automations.app AEO & AI Overview Optimizer plugin in the Claude plugin marketplace, and its listing describes the outcome as "a reversible owner-reviewed decision." The skill starts from a site's intended participation in Google Search generative AI features. It maps that intent to property-level inclusion evidence, to inheritance and to risks, and then to the decision itself. The listing also describes the whole plugin as written guidance only, with no built-in network client or telemetry, which applies to this skill as part of the bundle of 16.